**Postmortem: the hourly token export that lost its last hour**

*System.* A scheduled job copies hourly Claude token counts into an internal warehouse from `/v1/organizations/usage_report/messages`, the usage endpoint of the legacy Usage and Cost API for Claude Console organizations.

*What happened.* The job ran five minutes past each hour. Analysts noticed that the newest hour was often far too low, that the hour in progress never appeared, and that long backfills ended early.

*Cause one: reading too soon.* Usage typically shows up within about 30 minutes after an API request completes, and it can take longer. A time bucket (a fixed interval such as `1h`) that ended five minutes ago can still be partial or empty.

*Cause two: expecting live data.* The API returns a bucket only after it has ended. The current UTC hour is therefore absent by design, as are the current UTC minute and day at the other granularities.

*Cause three: ignoring pages.* The backfill stored only the first response. When a response contains `"has_more": true`, more data remains, and the client must repeat the request with `page=` set to the `next_page` value it received, until `has_more` is `false`.

*A fix we rejected.* One proposal was to poll every ten seconds until the numbers settled. Sustained polling is supported at once per minute; going faster is acceptable only for short bursts, such as fetching consecutive pages.

*Changes made.*
1. The job now starts later in the hour and rereads recent buckets, overwriting earlier values.
2. Backfills follow `next_page` to the end.
3. The frequently refreshed analyst dashboard reads cached results instead of calling the API.